Anthropic's Enterprise AI Transformation Guide says data quality and availability issues often surface mid-pilot, when teams discover their existing data isn't structured for AI applications. The guide advises pragmatic workarounds rather than pausing the pilot. One is to start with better-quality data subsets while simultaneously improving broader data practices; another is to use AI to help clean and structure the problematic data itself.